Slides had stopped helping a two-person startup's technical lead. He wanted to practice building AI agents on his own laptop, and he was curious how Anthropic teaches such things to its employees.

The workshops at Code with Claude: Extended Tokyo, scheduled for 11 June 2026, matched that wish. Anthropic described them as the same hands-on sessions it uses to train its own technical staff, adapted for attendees. They were laptops-open workshops from Anthropic's Applied AI team. The billing laid out a sequence: ship a first managed agent, give it memory, write evals (evaluations) "that move the score," compose multi-agent systems, and then put it all to the test in a live agent battle. The track ran alongside the event's Founder stage and Builder stage.